**Our prompts only just fit on Claude Opus 4.5. Same text, so they'll be the same size on Claude Fable 5, right?**

Don't rely on that. Claude Opus 4.5 predates Claude Opus 4.7, which introduced a new tokenizer. Claude Fable 5, 5.1 and 5.2 and Claude Mythos 5, 5.1 and 5.2 all use that tokenizer, and their usage and billing reflect its counts. Identical text comes out roughly 30 percent higher than on models before Claude Opus 4.7, with the exact increase depending on the content. Counts measured on the older model are therefore the wrong basis for judging context window fit, and equally wrong for estimating cost. Recount your prompts through the free token counting endpoint, `messages/count_tokens`, passing the ID you're moving to, here `"claude-fable-5"`.